The Zoho Projects plugin for Claude manages projects with six MCP (Model Context Protocol) tools, which are operations Claude can call on Zoho Projects data:

- `getAllProjects`
- `getProjectDetails`
- `createProject`
- `updateProject`
- `trashProject`
- `restoreProject`

Two of them retrieve project information, and the other four create, update, trash and restore projects. Among the plugin's 24 listed tools, projects are the only kind of object with trash and restore tools.